**Troubleshooting a first run of Claude for Foundation Models**

These entries cover early obstacles with Claude for Foundation Models, the beta Swift package that makes Claude a server-side model for Apple's Foundation Models framework.

**The package module isn't available in my target.** Installation has two parts. First the package is declared, either through **File** > **Add Package Dependencies…** in Xcode or in `Package.swift`:

```swift
dependencies: [
  .package(url: "https://github.com/anthropics/ClaudeForFoundationModels.git", from: "0.1.0")
]
```

Second, `ClaudeForFoundationModels` must be added to the target's own dependencies. Files that use it need both imports:

```swift
import FoundationModels
import ClaudeForFoundationModels
```

**App Attest authentication doesn't work in the Simulator.** This is expected. To develop without App Attest, use a Developer API key from the Claude Console that is scoped to one workspace. When the app ships, it needs App Attest or a proxy running on your own back end.

**I haven't set up payment for my organization.** Usage is charged to your Anthropic account at standard API pricing. Confirm that the organization has an available credit balance or an active billing method.

**A newly released model has no constant.** Constants such as `.opus5`, which corresponds to `claude-opus-5`, are compiled into the package along with each model's capabilities. New models are added in package releases, and `ClaudeModel` in Xcode lists the current set.

**The sample program won't run on my Mac.** `Examples/ClaudeExample`, the repository's command-line target, requires a macOS 27 host. There it streams one chat turn to the terminal, and `--search` turns on server-side web search for that turn.